### Backfilling six months of remote sessions

**Q:** We're loading half a year of remote sessions into a fresh database through the Compliance API. I planned to reuse our poller and set `updated_at.gte` six months back. It got a 400. Are older sessions unreachable?

**A:** You read them in a different order. With `order_by=updated_at`, the first-page bound must fall within the last 30 days, so Claude's Compliance API answered with this `invalid_request_error`:

```text
With order_by=updated_at, updated_at.gte or updated_at.gt must be within the last 30 days. To read older sessions, use order_by=created_at.
```

For the backfill, list in the default order, which is `created_at`:

```text
GET /v1/compliance/apps/sessions/remote?order_by=created_at
```

Remove the `updated_at` filter from that request, since such filters require `order_by=updated_at`. Follow `next_page` until it is `null`.